**We set up our MCP tunnel with programmatic access on Docker Compose. What's the full procedure for getting a new tunnel token?**

For Claude Platform MCP tunnels (research preview), rotation with programmatic access means re-running the setup component. First edit `docker-compose.yaml` and increment `--token-version` in the `setup` service command. Next, export the Workload Identity Federation identifiers and a newly minted OIDC JWT, run setup, load the new token and bring cloudflared up again. From `mcp-tunnel/`:

```bash
export ANTHROPIC_FEDERATION_RULE_ID=fdrl_...
export ANTHROPIC_ORGANIZATION_ID=00000000-0000-0000-0000-000000000000
export ANTHROPIC_IDENTITY_TOKEN=...

docker compose run --rm setup

export TUNNEL_TOKEN=$(sudo cat data/tunnel-token)
docker compose up -d cloudflared
```

Add `ANTHROPIC_WORKSPACE_ID` when your federation rule is workspace-scoped, and `TUNNEL_ID` only if you set it at install.